School administrators build timetables by chatting with a C# application, often for an afternoon of small adjustments. The developer wants to stop re-sending the whole exchange each time, but nothing has been typed yet when the chat window opens, so he wonders what to pass as the opening messages.

The fit is the helper for message threads, a beta Messages API feature that holds the conversation server-side for a short time. In the C# `Anthropic` package 13.2.0 or later, `Thread` is an extension method in `Anthropic.Helpers.Beta`. Its `Messages` property is required, so an empty list is passed when there is no history:

```csharp
client.Beta.Messages.Thread(new ThreadCreateParams { ..., Messages = [] })
await thread.Send(...)
```

The first `Send` creates the thread and later ones continue it. A thread expires 5 minutes after its last request, so after a longer pause the helper replays the conversation from memory on `thread_not_found`.